The `unit-economics` skill in Anthropic's private-equity plugin (anthropics/financial-services) grades retention in three tiers. Net retention (NDR), the percentage of beginning annual recurring revenue (ARR) retained including expansion, is best-in-class above 120%, good above 110% and concerning below 100%. Gross retention, which is the same percentage excluding expansion, is best-in-class above 95%, good above 90% and concerning below 85%.